**I rebuilt two possible leaves for one Access Transparency event and only one reproduces the root hash. Pass or fail?**

Pass. An event verifies when any one of the leaves you were supposed to rebuild reproduces the checkpoint's root hash.

In the transparency log (in beta, read through the Compliance API), a leaf entry is a version byte plus canonical JSON of the event's fields. For each new Activity Feed event, rebuild it under every leaf version that includes all optional fields served as strings; an event with none gets both `0x01` and `0x02`. Hash each entry as `SHA-256(0x00 || entry)`, fetch the inclusion proof, and walk the audit path from each hash at the event's index up to the root. If none matches, the served event is not the event the log committed.